**Asana's `/users` endpoints**

`GET /users/me` in the Asana REST API returns the authenticated user, and adding `opt_fields=name,email,workspaces.name` also returns the workspaces that user belongs to. `GET /users` lists the users in a workspace; its `workspace` parameter is required, and it accepts `opt_fields` too. `GET /users/{user_gid}` returns one user, where `user_gid` may be `me` or an email address. The asana-api skill in anthropics/claude-tag-plugins documents all three.

```
GET /users/me
GET /users
GET /users/{user_gid}
```